An archivist wants readers to click a footnote in Claude's answer and land on the highlighted passage in the original letter or report. The developer helping her has been searching the documents for matching sentences, which fails when a phrase repeats.

Document citations in a Claude Messages API response state the location directly. All three kinds carry `cited_text`, `document_index`, `document_title` (string or null) and `file_id` (string or null). Each adds a range suited to its document:

- `char_location`, for plain text: `start_char_index` and `end_char_index`
- `page_location`, for PDFs: `start_page_number` and `end_page_number`
- `content_block_location`, for content documents: `start_block_index` and `end_block_index`

These citations sit in the `citations` array of a `text` block. The developer reads a citation's `type`, identifies the document from `document_index`, and uses the matching pair of range fields to jump to the spot, showing `cited_text` as the quotation.